Marisol runs a one-person bookkeeping practice and spends most of her day working in Claude. Her business line is on RingCentral, and she keeps leaving her work to check who has called or texted. She wonders whether she can handle her phone from the same place she does everything else.

The Claude marketplace has a listing for this in its plugins section: RingCentral Phone, at claude.com/marketplace/plugins/ringcentral-phone. Its tagline is "Calls, SMS, and voicemail". According to the listing, RingCentral Phone helps a user manage their personal RingCentral communications directly from Claude, which is what Marisol wants for her own line. To start, she opens the listing page and uses its "Add to Claude" link.